**Prompts tab (MCP Inspector web client)**

The Prompts tab in the MCP Inspector web client lists the prompt templates of a Model Context Protocol server together with the arguments each accepts. Supply values for those arguments and the tab renders the messages that the template generates. It is the fastest way to confirm that a prompt yields what you intended. The tab is visible when the server has the `prompts` capability.